**One word, two unrelated things: "workspace" around Claude Tag**

Whenever the Claude Tag API (beta, for Claude Enterprise organizations) deals with a workspace, it means a Slack workspace. The workspaces familiar from Claude Platform are a different concept that Claude Tag doesn't use. Claude Tag lives in claude.ai, apart from the Claude Console and from Claude Platform's organizations, workspaces and API usage. Two practical results follow. An ID beginning with `wrkspc_` never identifies a Slack workspace, and a request behaves the same with or without the header the API ignores, `anthropic-workspace-id`.